Marisol runs a small family investment office. Most weeks she needs two things: fresh ideas for where to put money, and a deeper look at a listed company before she commits to it. She already does much of her writing and thinking in Claude and would rather not leave it for a separate research tool.

One plugin on the Claude marketplace is aimed at this kind of work. Canary Data's listing says it lets users "generate new investment ideas and perform in-depth analysis of any publicly traded business" from within Claude. According to the listing, it draws on proprietary Canary datasets, intelligence and synthesis.

The stated scope is publicly traded businesses, which fits the companies Marisol follows. To try it, she would open the Canary Data page on the Claude marketplace and use its "Add to Claude" link, which opens in a new tab.